After a week of work, a graduate student has finished code that lets an AI model query her lab's sample database. It runs, but she wrote it quickly and wants a short list of things to check before her labmates depend on it.

The mcp-builder skill in Anthropic's anthropics/skills GitHub repository supplies that list. It guides Claude through creating MCP (Model Context Protocol) servers, which let LLMs interact with external services through tools. Phase 3, Review and Test, opens with a code quality review covering four points:

- no duplicated code, following the DRY principle
- consistent error handling
- full type coverage
- clear tool descriptions

This review comes just before the build and test step of the same phase. The student would look for repeated blocks, compare how each tool reports failures, fill any gaps in typing and reread every description.